A re-ranking prompt is the prompt sent to Claude to reorder candidate documents found by a search. In the Claude Academy course on Claude with Google Cloud's Vertex AI, it supplies two inputs: the user's question and all the candidate documents, each accompanied by an id. It then asks Claude to select the k most relevant documents for answering the question, where k is the number of documents wanted. The selection is requested in order of decreasing relevance.